**Q: third-party MCP server, hosted remotely, want Claude to use it. what do I search for?**

Search for "MCP connector." The MCP connector API is the part of the Claude API that connects Claude to third-party remote MCP servers, which are servers that companies have deployed to give remote access to services and tools through the MCP protocol. The connector is Anthropic's side of the link. You still need the server's own documentation, the authentication credentials it requires, and the connection instructions from the company behind it. Before using the MCP connector with any third-party server, confirm that you trust it and review its security practices and terms.